**Q: We want a hook that users can't tamper with in Claude Desktop on 3P. Can I just drop a new Claude Code managed settings file on each machine?**

Not carelessly, because new managed settings can replace Claude Desktop's policy, including the sandbox. Deploy the hook this way:

1. Write it under the `hooks` key of the Claude Code managed settings.
2. Put its scripts on the device in a place where users can't change them.
3. Roll it out to each device using the procedure for adding a key to Claude Code managed settings, which exists because of that replacement risk.

If Code sessions get server-managed settings or a Claude apps gateway's `code` settings, add the hook there as well. A user's `disableAllHooks` setting doesn't stop hooks deployed like this.